**`claude plugin eval` runs with your identity**

`claude plugin eval` is the Claude Code shell command (v2.1.269 or later) that runs a plugin against a suite of test cases and scores the results. To do so, it loads the target plugin's skills, hooks, and agents and executes the eval suite on your own machine, as you. Aiming it at a plugin is the same trust decision as loading that plugin with `claude --plugin-dir`. Evaluate only plugins you trust.